At admin.claude.com > API keys, a parent Owner can switch on programmatic access to Claude activity feed events, chat data, and file content by turning on the Compliance API. This route applies to Claude Enterprise organizations whose parent organization is enrolled in Centralized Management. It is also the place where a parent Owner creates keys that cover every linked organization.